# How to Recover When a Conversation Outgrows Auto Mode's Classifier

Claude Code's auto mode uses a classifier to check actions before approving them automatically. A very long conversation can be too much for that check. These steps get the work moving again.

**1. Recognize the first warning.** Claude Code returns this to Claude:

```text
<tool> was not reviewed and did not run: the conversation is too long for auto mode's classifier. Claude Code will try to compact the conversation before the next request; if this action is still needed after that, issue it again and it will be reviewed normally.
```

The action was neither checked nor executed.

**2. Let the compaction happen.** Compaction shortens the conversation. Provided it works, your part is done: Claude can issue the action again and it receives an ordinary review.

**3. Watch for signs that it failed.** After a failed compaction, later actions that the classifier can't check produce one of these:

- a denial reading `gave no verdict (the conversation is too long for the check)`
- the message `Auto mode classifier transcript exceeded context window`

**4. Compact by hand.** In both cases, type this at the Claude Code prompt:

```text
/compact
```

Sending another ordinary message does not clear the `(the conversation is too long for the check)` denial. It comes back until the conversation is shorter.

**5. Prevent a repeat.** If you disabled auto-compact, enable it again so that Claude Code compacts by itself next time.

**Version note.** Before v2.1.302, sessions connected directly to the Anthropic API did not get a compaction from Claude Code when the conversation had become too long for the server's check.